A junior engineer at an events agency has inherited a Zoom bot that stays silent when people click its buttons. He doesn't know what is supposed to happen between the click and the reply.

The Zoom Team Chat skill (`build-zoom-team-chat-app`), in the partner-built Zoom plugin in anthropics/knowledge-work-plugins, describes the chatbot lifecycle as User Action → Webhook → Process → Response. A user does something, a webhook brings the event to the bot's server, the code processes it, and the bot responds. That gives him four stages to check in order. The skill's button handler shows the last three:

```javascript
// Webhook handler
case 'interactive_message_actions': {
  const { actionItem, toJid, accountId } = payload;

  if (actionItem.value === 'approve') {
    await sendChatbotMessage(toJid, accountId, {
      body: [{ type: 'message', text: '✅ Approved!' }]
    });
  }
}
```

If the webhook receives no events, the skill points to `troubleshooting/webhook-issues.md`.